**Q: I'm new to MCP. My tool just returns a number. Does its output schema have to describe an object, like the input one does?**

No. Under SEP-2106, a Final Model Context Protocol (MCP) proposal created on 2026-01-06, `outputSchema` (the schema describing what a tool returns) takes any valid JSON Schema 2020-12 object. That schema can validate a primitive such as your number, an array, or a complex composition. The two fields differ on purpose: `inputSchema` keeps its `type: "object"` requirement because arguments are always objects, whereas `outputSchema` has no such requirement because a tool's output can be any valid JSON. The SEP records the accepted design only, so look to the current MCP specification and changelog for authoritative requirements.